**Security review question: is there any downside to making both MCP tunnel images trust our TLS-intercepting proxy, just to be safe?**

There is a downside. In a Claude Enterprise MCP tunnel, an image needs the forward proxy's certificate authority (CA) when the forward proxy inspects that image's connections. The same trust is what lets the forward proxy read tunnel tokens, so adding the CA to an image that doesn't need it widens what the proxy can see.

Decide first whether the forward proxy inspects all connections or exempts the tunnel client. Then build only the images that this choice requires, which may be `tunnel-gateway`, `tunnel-client`, both, or none, depending also on whether the install uses a setup token or your own certificates.